**Can I treat Claude's Files API as a backup spot? I'd upload our source spreadsheets now and fetch them back whenever I need a copy.**

No, keep your own copies. The Files API only serves downloads for files that Claude generated, meaning files created by skills or by the code execution tool. Anything you uploaded yourself can be referenced by `file_id` in Messages requests, but its content can't be downloaded, and a download request for it returns a 400 error.

The file's metadata tells you which case you're in. A file is downloadable only when its metadata shows `"downloadable": true`. With the Python SDK, you can inspect it first:

```python
file = client.files.retrieve_metadata(file_id)
print(file)
```